The tear-sheet skill is part of the partner-built S&P Global plugin in the GitHub repository anthropics/financial-services, and it produces company tear sheets as Word documents. Its instructions to Claude on styling are strict: "You MUST use these exact functions to create document elements. Do NOT write custom docx-js styling code." Claude copies five component functions, written for the docx-js library, into the Node script it generates and calls them there. The skill's Style Configuration prose, which lists colors, typography and layout, remains as documentation, while the functions are described as the enforcement mechanism.